Sofia, a bootcamp graduate, wants a button in her React portfolio app that opens a Zoom meeting. She looks for Zoom's own example and wants to understand the order in which things happen.

According to the zoom-meeting-sdk-web skill (partner-built Zoom plugin, anthropics/knowledge-work-plugins), Zoom's official sample, zoom/meetingsdk-react-sample, uses imperative initialization rather than React hooks. It calls `ZoomMtg.preLoadWasm()` and `ZoomMtg.prepareWebSDK()` at module level, outside the component. On click, it POSTs `meetingNumber` and `role` to an auth endpoint and receives a signature. It then sets the `zmmtg-root` element's display to block and joins inside the `success` callback of `ZoomMtg.init`:

```tsx
document.getElementById('zmmtg-root')!.style.display = 'block';

ZoomMtg.init({
  leaveUrl: window.location.origin,
  patchJsMedia: true,
  leaveOnPageUnload: true,
  success: () => {
    ZoomMtg.join({
      signature,
      meetingNumber,
      userName,
      passWord,
      success: (res) => console.log('Joined:', res),
      error: (err) => console.error('Join error:', err),
    });
  },
  error: (err) => console.error('Init error:', err),
});
```